**Two places a real gate can go**

A risky action is protected when the check lives where the action happens. One option is your own code, which confirms that approval exists before it acts. The other is the tool that carries out the action, configured with `always_ask`. A separate custom tool that merely asks a person won't do, since under async tools in Claude Managed Agents the agent calls tools from scripts and keeps working while that question is open. Managed Agents is in beta (`managed-agents-2026-04-01`).